**Applying templates and changing PIN codes for Zoom Phone common areas**

Changing the PIN code of a common area in Zoom Phone takes a PATCH request to `/phone/common_areas/{commonAreaId}/pin_code`, with the common area's ID in the URL. That operation's ID is `UpdateCommonAreaPinCode`. Applying a template works from the template's side instead, since the URL carries the template ID:

```
POST /phone/common_areas/template_id/{templateId}
```

In the Zoom Phone API this second call is named `ApplyTemplatetoCommonAreas`, with a lowercase "to" in the middle of the identifier.